Forty people at an architecture studio use the Claude add-in for Office through Amazon Bedrock, all installed from one custom manifest file. Lucia, the studio's only IT person, wants everyone's traces sent to the same server without hosting an extra service or editing user accounts.

The manifest URL parameter channel fits. In a direct provider deployment of Office agents for Microsoft Office (Amazon Bedrock, Google Vertex AI, or a gateway), a custom OpenTelemetry collector can be set by appending two keys as query string parameters to the taskpane URL in the custom add-in manifest:

```
https://<addin-host>/taskpane.html?otlp_endpoint=https://otel-collector.your-domain.com&otlp_headers=Authorization=Bearer%20<token>
```

Lucia URL-encodes the values, which is why the space after `Bearer` appears as `%20`. `otlp_endpoint` is the collector's base URL and `otlp_headers` holds optional authentication headers. The configuration applies to every user who installs the manifest, though an Entra claim or bootstrap response supplying the same key overrides it.